A researcher keeps months of long conversations with Claude in Word, and today one failed to save. She suspects she has run out of room and asks her technician whether anything about space was reported.

Possibly. Claude for M365 keeps chat history on the device in browser storage. When an operation on saved chat history fails, such as a read, a save, or a delete, the add-in sends a usage event for that failure to Anthropic's server at `pivot.claude.ai`. If the browser reports its storage estimate, the event carries two byte counts: how much the add-in has stored in the browser, and the most the browser lets it store.

Both counts are unrounded, and both are the browser's estimates. They appear only when the browser reports that estimate, so a failure event may lack them.